**How to Keep a SIEM Current With the Compliance API Activity Feed**

The Activity Feed is the Compliance API's stream of `Activity` records, which describe events such as authentication, chat creation, file uploads, and administrative actions. A SIEM (security information and event management system) can ingest it incrementally with a cursor, a saved activity ID that marks how far you have read.

**1. Account for the ordering.** Results arrive newest first. When two activities share the same `created_at`, the activity ID decides their order.

**2. Page toward the present.** Starting from your cursor, request pages using `before_id`, and keep walking forward while `has_more` indicates that more pages remain.

**3. Recognize the stopping point.** A response with `has_more` equal to `false` means you have caught up to real time. Take `first_id` from that last response as the new cursor for the next run.

**4. Join to existing logs.** Five fields connect `Activity` records to what the SIEM already holds:

| Field | What it matches on |
| --- | --- |
| `actor.user_id` | user identifier |
| `actor.email_address` | email address |
| `actor.ip_address` | IP address |
| `actor.user_agent` | user agent |
| `created_at` | event time |

**5. Build rules on events, not on text.** The feed describes resource events and omits the wording of prompts and responses, so a SIEM rule that searches it for prompt text finds nothing. For Claude Console workloads and API-key-authenticated Claude API workloads, no other Compliance API endpoint supplies message content either, apart from flagged messages that come back from the Safety Cases API.